**Q: Our scripted `claude -p` runs on v2.1.309 had tool calls refused, yet I can't find matching safety events in our OpenTelemetry data. Where did they go?**

They may be refusals that happened because nobody could answer a prompt with no category, meaning a prompt whose check no `category` value names. Claude Code refuses calls this way in a `-p` run that has neither `--permission-prompt-tool` nor `--permission-prompts none`.

To find them, look for `tool_decision` events reporting `"reject"` with `source` `"config"` where no `claude_code.safety_event` shares the same `tool_use_id`.

The method assumes the session was sending safety events. On v2.1.307 through v2.1.311, a session stops sending them at its next feature-flag refresh unless it doesn't fetch feature flags, and v2.1.312 and later never send them.